The legal-builder-hub plugin, part of Anthropic's claude-for-legal GitHub repository, defines four freshness fields for community skill authors: `last_verified`, `freshness_window`, `freshness_category` and `verified_against`. They belong in the frontmatter of `SKILL.md` whenever a skill bundles reference content under `references/`, such as regulations, statutes, procedures, forms or checklists keyed to current law.

```yaml
---
name: my-legal-skill
description: ...
last_verified: 2026-04-15
freshness_window: 6 months
freshness_category: regulatory
verified_against:
  - https://www.ecfr.gov/current/title-16/part-312
---
```